Minh has Claude Code set to answer in Vietnamese. He decides to try speaking his prompts, sees a warning about his language as soon as he turns the microphone feature on, and worries that the replies will switch to English.

Voice dictation in Claude Code reads the same `language` setting that controls Claude's response language, but it supports a list of 20 languages, and Vietnamese isn't among them. When the setting is not in the supported list, `/voice` warns on enable and falls back to English for dictation. Claude's text responses are not affected by this fallback.

Minh can leave the setting alone, dictate in English, and keep his response language. Changing `language` in `/config` to a supported language such as French (`fr`) would change both dictation and responses. Dictation needs a Claude.ai sign-in and a local microphone.